**Q: I logged a request from my Agent SDK app and searched the system prompt for Claude Code's system reminders. Nothing. Were they dropped?**

Probably not, because they don't live in the system prompt. System reminders are context that Claude Code adds to the conversation, such as CLAUDE.md contents or hook output, so in a logged request you find them in the `messages` array.

A reminder takes one of two forms there. It can sit inside a user message, wrapped in `<system-reminder>` tags. On some models it arrives instead as its own message with the `system` role. Check for both: search user messages for the `<system-reminder>` tag, and scan the array for entries whose role is `system`.